**New to this. When I revoke a Claude API key, how do I tell the API which key I mean? Do I paste the key itself somewhere?**

You identify the key by its ID, which goes in the URL. The Revoke API Key endpoint (in the beta organization section of the Claude API) has a single path parameter, `api_key_id`, a string holding the ID of the API key to turn off. A path parameter is simply a value that you substitute into the URL path. An example ID is `apikey_01BcDeFgHjKmNpQrStUvWxYz`, which gives this request:

```
POST /v1/organizations/api_keys/apikey_01BcDeFgHjKmNpQrStUvWxYz/revoke
```

Double-check the ID first, because revoking a key can't be undone.